HTTP+SSE is a Model Context Protocol (MCP) transport that had been deprecated since protocol version `2025-03-26`. Specification revision 2026-07-28 reclassified it as Deprecated under the feature lifecycle policy, through SEP-2596. That status means the transport remains in the specification but is scheduled for removal, and new implementations should not adopt it. Implementations using HTTP+SSE should migrate to Streamable HTTP.